# Tool Reference: The Flipsnack Connector for Claude

The Flipsnack connector in the Claude marketplace has 12 tools for working with flipbook collections. Eleven names begin with `collection_`, and one begins with `user_`.

```
collection_create
collection_delete
collection_get_collection
collection_get_embed
collection_get_list
collection_get_permissions
collection_get_reader_stats
collection_get_stats
collection_send_email
collection_set_permissions
collection_update
user_get_stats
```

## Finding collections

Collections can be listed and searched in three ways: by status, by folder or by keyword. Any collection can then be opened in full, and those details contain its direct link.

## Creating a collection

A new collection comes from a PDF, which the connector imports from a public URL.

## Reading analytics

Three tool names end in `_stats`: `collection_get_stats`, `collection_get_reader_stats` and `user_get_stats`. The connector reads analytics at three levels:

| Level | What it covers |
|---|---|
| One collection | Impressions, views, time spent and downloads, with an optional date range and a per-page breakdown |
| One reader | Analytics for a single reader of a collection |
| Whole account | Totals across the Flipsnack account |

The levels answer different questions. Someone asking how one brochure performed over a given period needs the collection level with a date range. A question about a particular person's reading of that brochure belongs at the reader level, and a question about the account as a whole calls for the totals.